Permitting a named host in a Claude Managed Agents cloud environment (beta `managed-agents-2026-04-01`) takes one extra line in the creation request to `POST /v1/environments`. The starting point is limited network access that still allows package managers and MCP servers:

```json
{ "type": "limited", "allow_package_managers": true, "allow_mcp_servers": true }
```

To let `api.example.com` through as well, the developer adds this member to the same object:

```json
"allowed_hosts": ["api.example.com"]
```

The object that holds all of these settings is `networking`, nested in the environment's `config`.